List organization users opens the Compliance API sequence (Claude Enterprise only) for deleting a classic claude.ai project, the kind that bundles chats, while chats are attached. Its user IDs are needed because `project_ids[]` requires at least one `user_ids[]` value. The next two requests list the chats and delete each one permanently:

```
GET /v1/compliance/apps/chats?user_ids[]={user_id}&project_ids[]={project_id}
DELETE /v1/compliance/apps/chats/{claude_chat_id}
```

A chat can instead be moved out of the project from claude.ai. With no chats left attached, retry Delete project.